**`timeout_seconds` versus `max_wait_seconds`**

`timeout_seconds` (set by Claude in a `wait` call) and `max_wait_seconds` (set in the wait tool's entry in `tools`) together fix how long your application holds a wait call, that is, leaves it unanswered: the smaller value applies. With neither set there is no limit, so consider one of your own. A wait longer than the cache's lifetime loses the cache. The limit covers one wait only, and Claude can call `wait` again, so giving up on a call that never finishes means ending the call. This describes Claude API async tools, on models that support them.